**Running code after the last batch arrives, or after an error**

A dashboard that loads Claude API message batches asynchronously needs to know when loading has finished and whether it went wrong. The Anthropic Java SDK provides two routes. One is an `AsyncStreamResponse.Handler<>` overriding `onNext(MessageBatch batch)` and `onComplete(Optional<Throwable> error)`. The other stays with futures, where a non-null `error` signals failure, by way of `onCompleteFuture()` and `whenComplete`:

```java
CompletableFuture<BatchListPageAsync> pageFuture = client.async().messages().batches().list();

pageFuture.thenAccept(page -> page.autoPager()
    .subscribe(batch -> {
        System.out.println(batch);
    })
    .onCompleteFuture()
    .whenComplete((unused, error) -> {
        if (error != null) {
            throw new RuntimeException(error);
        } else {
            System.out.println("No more!");
        }
    }));
```